Using Claude with Android apps is supported on all Claude plans. It works with both native and third-party apps for messaging, email, calendar, alarms, timers, location services and maps. Two parts are restricted by plan. Access to Health Connect, Android's centralized platform for health and fitness data, is in beta on Pro, Max and Ultra plans only. The location tool can't be accessed by members of Team or Enterprise plans at this time.